**Questions and answers on the catalog-listings skill**

*Where is the skill, and when does it apply?*
It is a skill of the merchant agent in Anthropic's GitHub repository `anthropics/commerce-agents`, in the file `merchant-agent/skills/catalog-listings/SKILL.md`. It applies to creating and improving listing content: titles, descriptions, attribute completeness, categorization fixes, image callouts written as text, edits from material the operator supplies, and content-quality audits and bulk fixes across many listings. The operator is the staff member working with the agent.

*Does it help with a question about how a listing is performing?*
No. Its description says it is not needed for such questions.

*Is Claude meant to offer rough suggestions or final copy?*
Final copy. The skill asks for a finished title or description, "approvable unchanged", that covers what the item is, who it is for, and what the record shows is notable.

*How bold can the copy be?*
A strong claim is allowed only where an attribute backs it. A superlative with nothing behind it is omitted.

*What happens when a listing needs a photo?*
The skill has Claude write an image callout, which is text describing the shot to add and what that shot should show. The listing itself is not to be written as though the photo exists.

*How is a listing moved to a different category?*
The move is staged in the same turn as a listing update like any other. The destination is a category that a catalog read returned.

*What if no catalog read returned a suitable category?*
Then the name that the request implies is used, and the note records it as the assumption. The preview displays the category before and after the change, and it is the place where the operator corrects the name.